**In my trace viewer I want one waterfall: Claude API call on top, my MCP tool handler nested below. Where in the MCP message is the parent ID?**

Look in `params._meta`. The Claude API puts a W3C `traceparent`, the standard value that carries trace context, in that field of MCP requests such as `tools/call`. Use it as the parent context when your server starts its spans, and they nest under the API's OpenTelemetry spans. In a `tools/call` request, the `traceparent` references the MCP client span, so that span becomes your handler's parent.

The value arrives for servers connected with the Messages API's MCP connector or the Managed Agents MCP connector. It is sent when your request has a `traceparent` header or a destination receives that request's spans.